Your Anthropic account team controls whether customer-managed encryption keys (CMEK) are on for your organization. This matters when the Claude Console still shows no **Encryption keys** section after you have selected **Organization** from the dropdown menu at the top of the Data retention page. Two causes are possible at that point. Your role may not include the section, or CMEK may not be turned on, which is the case that the account team handles.